A running-coach app wants its agent to carry notes about each athlete's training from one conversation to the next. The developer tells the agent to look for a notes directory in its sandbox, but on AWS no such directory appears.

With Claude Managed Agents on Amazon Bedrock (beta), a memory store isn't mounted as a directory. The agent works with memories through a toolset, so add `memory_toolset_20261030` to the agent's tools. In Python, the stores themselves are at `client.beta.memory_stores`.

Check the default permission policy before launch. For the memory toolset it is `always_allow`, so the agent writes and deletes memories without your approval. If a coach should confirm those calls, set this policy in the toolset's `default_config.permission_policy` and on each `configs` entry that names another policy:

```json
{"type": "always_ask"}
```